The owner of a dog-grooming salon uses several apps and has no idea which to link first in Anthropic's Small Business plugin. She also worries that setup will steer her toward someone's preferred product.

The `smb-onboard` skill's onboarding checklist answers the first concern with a connector priority matrix. It takes the owner's stated primary headache and maps it to two categories of tool to link first, plus a prove-value recipe, a real run that shows what the plugin can do. Scheduling overload, for example, maps to calendar, then mail, with `business-pulse`.

On the second concern, the plugin never recommends a vendor inside a category, a rule set in its `shared/connector-neutrality.md` file. It asks the groomer what she already uses for her calendar and connects that.